**`client.messages.create` and `client.messages.stream` (Anthropic TypeScript SDK)**

`client.messages.create({ ...params })` is the Anthropic TypeScript SDK method that sends POST /v1/messages. It takes one object of request parameters and returns a `Message`. Its sibling `client.messages.stream(body, options?)` has a different signature and a different return type: a `body` argument comes first, an optional `options` argument follows, and the result is a `MessageStream`.

```ts
client.messages.create({ ...params })  // -> Message, POST /v1/messages
client.messages.stream(body, options?) // -> MessageStream
```